**Our staff keep getting asked to approve settings from our config server when Claude Desktop starts. How do I stop that?**

Set `trustBootstrapDelivery` ("Trust bootstrap-delivered settings") to `true`. This boolean, available in Claude Desktop on third-party (3P) deployments since version 1.26832.0, skips the consent prompt for what the bootstrap server delivers, such as sign-in addresses, inference endpoints, helper scripts and connectors.

```json
{"trustBootstrapDelivery": true}
```

If you leave it unset, the prompt is skipped only when machine-wide device management set the bootstrap URL. When a machine-wide device management profile sets `bootstrapUrl`, users are asked only if `trustBootstrapDelivery` is `false`. Put the key in an MDM profile or the local configuration file, since a bootstrap response can't set it.